# Self-test: true or false on Claude's compaction and preserved thinking beta

The statements below concern compaction and preserved thinking on Claude Platform, the feature that keeps thinking blocks valid in turns that follow a compaction summary.

**1. The feature is part of the standard API on every Claude model.**
False. It has beta status, it is limited to select models, and developers reach it through the Messages API.

**2. Requests need a specific beta header.**
True. The required header is `compact-2026-09-04`. With the Python SDK on the Claude API, it is passed like this:

```python
response = client.beta.messages.create(
    model="claude-haiku-5-5",
    max_tokens=8192,
    betas=["compact-2026-09-04"],
    thinking={"type": "adaptive"},
    messages=history,
)
```

**3. A beta header marks a feature that has already joined the standard API.**
False. Beta headers such as `compact-2026-09-04` work in the earlier period: they give access to experimental features and new model capabilities before those become standard.

**4. Amazon Bedrock offers the beta on Claude Opus 5.6.**
False. Bedrock's list stops at four models: Claude Fable 5.1, Claude Opus 5.5, Claude Sonnet 5.5 and Claude Haiku 5.5.

**5. Every model on Bedrock's list has the beta on all the other platforms too.**
False. Claude Opus 5.5, Claude Sonnet 5.5 and Claude Haiku 5.5 do: they are supported on the Claude API, Claude Models on Google Cloud (Google managed), Microsoft Foundry in both its Anthropic-hosted and Azure-hosted forms, Amazon Bedrock and Claude Platform on AWS. Claude Fable 5.1 is the exception, because Microsoft Foundry (hosted on Azure) doesn't list it.

**6. Claude Sonnet 5.5 and Claude Haiku 5.5 accept `block_binding` with any thinking setting.**
False. On those two models, `block_binding`, which holds the `prefix_mismatch_behavior` setting for thinking blocks that no longer match their conversation, works only with `thinking: {"type": "adaptive"}`.